Single quotes surround the value of `CMA_MAIL__PASSWORD`, the SMTP password, in the `.env` file of self-hosted Claude Managed Agents on Docker Compose:

```text
CMA_MAIL__PASSWORD='your-password'
```

A single quote that belongs to the password is written as `\'`. Two patterns are not allowed in the password: a backslash as the final character, and a backslash placed immediately before a single quote.